Claude Opus 5 belongs with the Opus 4.x group, not with its successors, in Message Batches API pricing. It costs $2.50 / MTok input and $12.50 / MTok output (MTok is one million tokens), the same as Claude Opus 4.5, 4.6, 4.7 and 4.8. Batch requests on Claude Opus 5.5 or Claude Opus 5.6 are cheaper, at $2 / MTok input and $10 / MTok output.